**Importing into Zoom Docs: one classic scope pair per operation**

Bringing content into Zoom Docs by import involves three operations with separate classic OAuth scopes. Creating a file upload, whether for a docs import or for attachments, falls under `docs_file_uploads:write` or `docs_file_uploads:write:admin`. Creating the new file by import belongs to `docs_import:write` or `docs_import:write:admin`. Checking the file import status is covered by `docs_import:read` or `docs_import:read:admin`. This mapping is recorded in `classic-scopes.md`, part of the Zoom plugin for Claude.